`brief` is the part of the Rootly plugin for Claude that generates a concise stakeholder brief for an incident. What it creates is an executive summary with key details, impact, timeline and current status. It sits among the tools of the Rootly plugin, which the Claude plugin marketplace lists for full-lifecycle incident management from the IDE.